Say three tabs are open and a call alters just one of them. The tab report your application sends to the Claude API still lists all three, each with its `tab_id`, `title`, and `url`, and with exactly one flagged `"active": true`. Had the call left no tabs open, an empty list would be valid and no active flag would be needed. This complete-inventory rule defines the `tabs` array of the `browser_state` block in the browser use tool (`browser_toolset_20260801`).